**An introduction repeated in every conversation**

Kenji opens each new chat with Claude the same way: he is a civil engineer, he works in metric units, and he prefers short answers without basics explained. The topic changes daily, but the preamble never does.

Instructions for Claude is the place for it. This is a short note in Settings that Claude keeps in mind in every conversation. It suits things like who the user is, what to assume and how to talk to them.

Kenji goes to Settings and writes: "I'm a civil engineer. Assume metric units. Keep answers brief." He sets it once and it applies everywhere. That reach makes it right for preferences that hold across all his work. Rules for a single bridge job fit better in a Project, which holds files and instructions for one ongoing piece of work.